A platform engineer has created a certificate authority (CA) for a Claude Enterprise MCP tunnel and hopes to let the tunnel stack's setup component issue the proxy's server certificate. Two conditions rule out that plan. Deploying through Kustomize or `kubectl apply` is one. Needing the CA key to stay outside the deployment is the other. If either holds, supplying just the CA falls short, and the engineer has to install with the "your own server certificate" option.